**Q: I saw that Claude can make dashboards and animations now. I'm on a paid plan, so do I get both?**

Not necessarily, because the two products launched with different availability. On October 8, 2026, Anthropic announced Claude Dashboards and Claude Motion, both in beta. Claude Dashboards, which turns company data into a dashboard that stays current, is in beta on paid plans. Claude Motion, which turns an idea into an animated explainer, is in beta on Team and Enterprise plans. A paid plan therefore qualifies you for the Dashboards beta, while the Motion beta was announced for Team and Enterprise. On Enterprise, both are off by default until an admin turns them on.